# Decision guide: what follows a sample size calculation

In Anthropic's clinical-trial-protocol skill, part of the anthropics/healthcare repository, Step 4 runs the script `scripts/sample_size_calculator.py` before Section 9 of the protocol is written. Claude's next actions depend on whether the script worked.

## The script succeeded

Claude reports the outcome to the user and reads the saved file, `waypoints/02_sample_size_calculation.json`.

The user sees three computed figures:

- n_per_arm, the sample size per arm
- n_total, the total before any adjustment
- adjusted_n_total, the total after allowing for dropout, which is also presented as the final enrollment target

These numbers are destined for Section 9.2, Sample Size Determination, and the message says so.

From the JSON file Claude extracts the endpoint type, n_per_arm, n_total and the dropout-adjusted size. The input assumptions are pulled out as well: effect_size and std_dev or else p1 and p2, along with alpha, power and dropout.

## The script failed

The skill falls back on what it calls a pattern-based approach. Claude looks at the similar trials found during the Step 1 research and uses their enrollment numbers for the target. That substitution must be disclosed prominently, in these words:

> "Sample size calculation could not be performed. Enrollment target based on similar trials: [NCT numbers]. Requires biostatistician review and validation."

The bracketed placeholder is filled with the NCT numbers of the trials relied on.

## In either case

The README describes the skill's output as a preliminary protocol only. It does not constitute FDA or IRB determination or approval, and it does not replace review by a professional biostatistician.